**Who can edit `remoteFileDownloads` in Claude Desktop**

`remoteFileDownloads`, the key that limits file downloads from SSH hosts and WSL Code sessions in Claude Desktop 5.1231.0 or later, is editable by users or not depending on where it is set. Delivered through device management in a machine-scoped profile or policy, it is out of their reach, because users can't edit such a profile or policy. Set in the in-app configuration window, where it appears from version 5.11492.0 while Code is enabled, it is a value that the user can change.